Administrator settings on a Claude Enterprise plan can shape what appears in the model menu. An administrator may turn off a model or an effort level (the setting for how much thinking Claude applies to a response) for a given role, so a person in that role won't find it. An administrator may also configure the model and effort level on which every new chat starts. That starting configuration doesn't bind the conversation: you can still change both the model and the effort level within a chat.